A first-year mechanical engineering student has a problem set with mixed plots: a sine curve for a vibrating spring, a circle for a wheel's path, a shaded inequality and a curve given in polar form. He wonders whether one tool in Claude is meant for all of these or only for simple lines.

The Graphing Calculator plugin in the Claude marketplace includes a component named graphing-calculator, and its description covers each item on his list. It is for use when someone wants the graph of a formula, "such as a line, a parabola, a sine curve, a circle, an inequality, a polar or parametric curve or a surface in 3D". The description also names tasks from physics or engineering.

The student selects "Add to Claude" on the listing at claude.com/marketplace/plugins/graphing-calculator and types each formula to get its graph.